# Troubleshooting: a Claude API message thread won't continue

**Symptom.** A request that carries `"thread": {"type": "continue", "previous_message_id": ...}` fails, and the Python SDK raises `anthropic.NotFoundError` or `anthropic.BadRequestError`.

**Background.** Message threads (beta flag `message-threads-2026-08-12`, passed in `betas`) hold the system prompt and earlier messages on the server. The first call creates the thread with the full conversation, and later calls send only the new message.

**Diagnosis.** Read `error.details.error_code` in the error body. Three values tell you that the thread can't be continued:

- `thread_not_found`
- `thread_already_continued`
- `thread_continue_in_flight`

Any other code, or no code at all, is a different failure, and the handler should re-raise it.

**Fix.** Resend the whole conversation on a new thread. In this code, `send` is your own function that makes the Messages request and returns the response message, and `fixed` holds the settings that every request shares, such as the model, `max_tokens`, and `cache_control`.

```python
import anthropic

THREADS = "message-threads-2026-08-12"
LOST = ("thread_not_found", "thread_already_continued", "thread_continue_in_flight")

def ask(send, fixed, system, history, previous_id):
    whole = fixed | {"system": system, "messages": history, "thread": {"type": "create"}}
    request = whole
    if previous_id:
        request = fixed | {"messages": history[-1:]}
        request["thread"] = {"type": "continue", "previous_message_id": previous_id}
    try:
        return send(betas=[THREADS], **request)
    except (anthropic.NotFoundError, anthropic.BadRequestError) as e:
        details = e.body.get("error", {}).get("details") if isinstance(e.body, dict) else None
        if (details or {}).get("error_code") not in LOST:
            raise
        return send(betas=[THREADS], **whole)
```

**Precondition.** The fallback works only if your client still has the system prompt and every message. Append each user turn and each assistant reply to `history` even while the thread is healthy, and use the recovered response's `id` as `previous_id` on the next call.